Newly hired into a hotel group's legal team, a junior lawyer asks what a "negotiable but not ideal" contract term actually looks like, since the phrase means little to him without cases.

Four examples appear in the `/review-contract` skill, part of the Legal plugin in Anthropic's knowledge-work-plugins repository, under its YELLOW (Negotiate) label. YELLOW marks a clause outside the organization's standard position but inside a negotiable range. The examples are:

- A liability cap at 6 months of fees when the standard is 12 months, which is below standard but negotiable.
- Unilateral indemnification for IP (intellectual property) infringement when the standard is mutual, a common market position but not the preferred one.
- Auto-renewal with 60-day notice when the standard is 90 days.
- Governing law in an acceptable but not preferred jurisdiction.

The plugin's analysis is not legal advice and should be reviewed by qualified legal professionals.